A `spend_limit_id` field, such as the one in each row of `GET /v1/organizations/spend_limits/effective`, points to a configured spend limit in a Claude Enterprise organization. Passing that ID to `GET /v1/organizations/spend_limits/{spend_limit_id}` returns the configured row for inspection. The Spend Limits API requires an Enterprise Admin API key with the `read:spend_limits` scope for this lookup. The Python SDK exposes it in the beta namespace:

```python
client = anthropic.Anthropic()

spend_limit = client.beta.organization.spend_limits.retrieve(
    "spl_01XyZaBcDeFgHiJkLmNoPq"
)

print(f"id: {spend_limit.id}")
```